Accepted effort levels on the Claude API depend on two things: the Claude model and the `thinking` setting that the request sends. An effort sweep, which tests one workload at several levels, is limited to the levels valid for that combination. Defaults add a second source of variation, since the default level differs between models. For that reason a request should state its effort level explicitly rather than leave it to the model's default.